Instructions loaded from a remote server tell Hana's data-analysis agent to consult `scripts/extract.py`. The agent's file-read tool reports that nothing exists at that path.

No local file exists, because the skill (a directory containing `SKILL.md` and supporting files) is served over the Model Context Protocol (MCP). The non-normative host sketch in SEP-2640, the MCP Skills Extension (created 2026-04-23, status Final), has the host application expose a general-purpose resource-reading tool for this case:

```json
{
  "name": "read_resource",
  "description": "Read an MCP resource from a connected server.",
  "inputSchema": {
    "type": "object",
    "properties": {
      "server": {
        "type": "string",
        "description": "Name of the connected MCP server"
      },
      "uri": { "type": "string", "description": "The resource URI" }
    },
    "required": ["server", "uri"]
  }
}
```

Both `server` and `uri` are required strings. Once Hana adds the tool, the model can request a skill's supporting files from the right server. The tool reads any MCP resource, so it is also useful outside skills.